On Monday, Marcus edited the manifest for Claude for PowerPoint, which his university connects to Google Cloud Vertex AI, and redeployed it from the Microsoft 365 admin center. Days later, staff still see the add-in behave as it did before the edit.

The first thing to check is the manifest's `<Version>` element. Microsoft requires a higher version number for every manifest change, and without one, Office can keep using the old manifest. Marcus had left the number at `1.0.0.1`, so he raises it:

```xml
<Version>1.0.0.2</Version>
```

He then redeploys from the Microsoft 365 admin center. The same step belongs to any change in a Claude for M365 add-in manifest, whether it moves a credential from after `?` to after `#` in a URL or edits another configuration key. The number goes up before the redeployment.